"Ask the big model when you're stuck" is the instruction in a build-repair agent for a robotics team, where a cheap Claude model does the work. After the team lowered effort, the logs show almost no escalations and scores dropped.

This design is the advisor pattern: a cheaper executor runs the loop and consults a frontier model on hard decisions. It pays when the capability gap between the two models is wide and the executor actually consults.

The consult rate is the fragile variable. Lowering effort can drop a pairing from consulting on most tasks to almost none, and the pairing then scores below the executor alone. Asking the executor to recognize hard cases demands the very judgment that it lacks, so gating the consult well requires a cheap signal. The team should track the consult rate whenever effort changes.